Priya uses a particular model in Claude Code every day and wants Claude in her team's Slack channel to start on it too, but it isn't in the list when she goes to choose. The control is Claude Tag's **Model** setting, the model that new sessions in a scope (a channel, a workspace, or the whole organization) start on. It is set in the **Model** row on the main Claude Tag page at `claude.ai/admin-settings/claude-tag` for the whole organization, and on each workspace's and channel's page.

The gap she sees is expected. The picker shows the models her organization allows for Claude Code, leaving out any that Claude Tag doesn't support, so it can be missing models visible in Claude Code itself. She chooses from what the picker lists on her channel's page.